**Q: Okay, so I've installed the Prisma plugin in Claude Code. Do I now have to learn some special command syntax to get it to do things with my database?**

No special syntax is needed. Once the Prisma plugin is installed, users interact with their Postgres databases through natural language prompts. The plugin's marketplace listing gives examples, including these four:

- "Set up this project with a new database in us-east-1"
- "Check my migration status and create a new user preferences table"
- "Create a new database from the most recent backup"
- "Open Prisma Studio and show me the data in my users table"

Each is an ordinary sentence. They cover creating a database in a named region, checking migrations and adding a table, building a database from a backup, and browsing a table's data in Prisma Studio.